**Q: What does Claude check in Sections 6 and 7 before it finishes the intervention step of the clinical trial protocol skill?**

In Anthropic's anthropics/healthcare GitHub repository, the clinical-trial-protocol skill has a Step 3 subskill called Clinical Protocol Intervention Details, defined in `03-protocol-intervention.md`. Its quality checklist tells Claude to verify two structural points before finalizing. Section 6 (Study Intervention) must have been generated with all required subsections, 6.1 through 6.6. Section 7, which covers study intervention discontinuation and participant discontinuation or withdrawal, must include all three of its subsections, 7.1 through 7.3. The last of those, 7.3, is Lost to Follow-Up. The skill produces preliminary protocols only, and its output is not an FDA or IRB determination or approval.